**Can I measure how often our live Claude Sonnet 5.5 traffic fails the prefix check without altering what the model sees?**

You can observe it passively. Add the beta header `thinking-binding-controls-2026-08-01`, leave `prefix_mismatch_behavior` unset, and log the `input_transformations` array from each response. The header adds that array and doesn't change what the model receives.

Monitoring is useful because Claude Sonnet 5.5, like Claude Fable 5.1, Claude Opus 5.5, and Claude Haiku 5.5, might return no error when a thinking block fails the prefix check (meaning, for example, that `system`, `tools`, or an earlier message changed after Claude produced it). The failing blocks then reach the model and you're billed for them. Each one appears in the array as a `thinking_mismatch_allowed` entry.